Why did two separate runs, on October 7 and October 8, 2026, both show uncached token cost at just 1.7 times the cached cost? Session length accounts for it. Anthropic's scripted Claude Haiku 5.5 sessions on Claude Managed Agents had a median of 4 requests, and the bulk of their input was tool results arriving second or third in that sequence. Such late content was read from the cache once or twice at most, which limits the benefit of prompt caching.